**Q: What sits under the spans for sending events to, or updating, a Managed Agents session?**

Sending events, for example with this Anthropic SDK call (C#, Go, Java, PHP and Ruby spell it differently), produces `anthropic.sessions.events.send` OpenTelemetry spans:

```
client.beta.sessions.events.send()
```

The Claude API's span has an `anthropic.session.turn` child for each turn, meaning the agent's work on a thread for one trigger, that starts because of the request's events. The API's `anthropic.sessions.update` span has one for each turn that resumes because the request raises or removes the session budget. Both API spans also have MCP client spans as children. For either method, the SDK span's child is the API span for that request.